Faster implementation of new features across teams was the reason Grab was exploring MCPs for its backend infrastructure, as reported in Anthropic's case study. A related plan called for standardized infrastructure that would let multiple engineering teams contribute more efficiently, along with broader capabilities for the Merchant AI Assistant. These were plans and exploration, not finished work. The case study adds that Grab regards Claude as its merchant support ecosystem's long-term foundation.